**The ungrouped total**

Leaving out both `claude_project_id` and `tags.claude_project[cost_code]` makes a Usage and Cost Analytics API cost request return one row for the entire range. In the Python SDK:

```python
import anthropic

client = anthropic.Anthropic()

rows = client.beta.organization.analytics.cost.list(
    starting_at="2026-11-01T00:00:00Z",
    ending_at="2026-12-01T00:00:00Z",
    limit=1000,
)

for row in rows:
    print(row.cost.amount)
```

Use that figure, a decimal string in cents, to check a report grouped by project and project tag (beta, Claude Enterprise with access to project tags). The `amount` values from all rows on every page should add up to it, apart from rounding in the last few decimal places.